**Q: Is there some way to compare the before and after state of Claude Code team memory for a given change?**

The `claude_code_team_memory_updated` activity, returned by `GET /v1/compliance/activities` in the Claude Compliance API, can carry three fields for this:

- `previous_checksum`: the checksum of the team memory before the change. It is null when the memory did not exist.
- `new_checksum`: the checksum of the team memory after the change.
- `version`: the version number of the team memory store after the change.

The checksums give you both sides of the change, while `version` describes only the resulting state, and there is no matching field for the earlier version. All three are optional and nullable, so check that a field is present before you use it.